**Q: Why would Anthropic build a tool that rewrites my prompts? Can't developers just learn to write good ones?**

Anthropic's reasoning for the prompt improver, the Anthropic Console tool in which Claude automatically refines existing prompts, starts from the claim that prompt quality plays a significant role in how successful a model's responses are for a given task. Its October 14, 2024 announcement then pointed to two obstacles. Prompting best practices take time to implement, and they often vary across model providers. The prompt improver has Claude apply prompt engineering techniques for the developer, and Anthropic calls it ideal both for hand-written prompts and for prompts first written for other AI models.